The tunnel client of a Claude Enterprise MCP tunnel stack connects straight to Anthropic when it hasn't been given the forward proxy's address. Such a client passes the standard connection checks, such as finding `relay authenticated` in its log, so those checks don't prove that the network's HTTP forward proxy is in use. Once the egress policy or the network team shuts the direct route, the client loses its connection.